A phrase such as "standard margin applied," a margin percentage, or a mention of a default rule, customer-specific rule or discount tier is enough to stop a quote or supplier package from going out. So is any rate value, confirmed or placeholder, taken from an `MFG_*` variable or the plant profile, along with any figure that multiplies one of those values by something. These rejections come from reading the delimited sendable text alone before sending, a step that Anthropic's Claude for Manufacturing plugin calls the outbound document check.